**Customize page in third-party deployments of Claude Desktop**

Customize became a full page in third-party (3P) deployments with Claude Desktop v2.2553.0 (2026-09-17). It received redesigned Skills, Plugins and Connectors lists, which offer search, an Add menu and a page per item. These lists took the place of the old tables in Settings. The same update moved Memory under Settings.